Four cache breakpoints is the limit for a Claude API request, and a batch action from the computer use or browser use toolset can use them up for no gain. Suppose three of a turn's member `tool_use` or `tool_result` blocks are marked: three of the four slots are spent, but all three take effect at the end of the batch and act as one breakpoint. For that reason, place at most one `cache_control` marker per turn.